An operations manager at a make-to-order machine shop wants help with the daily paperwork: pricing jobs, writing up quality problems, working out why a machine stopped, and pulling together the morning figures. She also wants to know whether anyone will answer if something breaks.

Claude for Manufacturing, a plugin in Anthropic's claude-plugins-official GitHub repository, covers that work with twelve skills. They include quoting make-to-order jobs, writing nonconformances and 8Ds, diagnosing breakdowns and reporting the morning numbers. To start, she installs it from the Claude plugin directory and says "set us up".

On support, the README is direct. It labels the plugin a reference implementation, "Not actively maintained or monitored, and not accepting contributions." Issues and pull requests may not receive a response, and the project is provided AS IS, without warranty.